**Answering a question when the answer is scattered**

Priya, an account manager, is asked whether her company's product supports single sign-on with Okta. She remembers a mention in the docs and another in an old customer thread, and she wants to know how far to trust each before replying.

Anthropic's Customer Support plugin has a command for this, `/research`. It does multi-source research on a customer question or topic, synthesizing information from several sources and attaching confidence scoring. Priya would type:

```
/research Does our platform support SSO with Okta?
```

In the README's illustrative example of this very question, Claude searches docs, the knowledge base, previous conversations and web sources. It then gives a synthesized answer with a confidence level and source attribution. Priya can see how sure the answer is and where it came from before she passes it on.